The suspected-breach procedure for MCP Tunnels (private beta) applies when tunnel credentials, TLS keys or another part of the system may be compromised. It has six steps, in order:

1. Stop the deployment immediately with `helm uninstall` or `docker compose down --timeout 0`.
2. Remove the MCP servers from Claude under Organization Settings → Connectors.
3. Archive the tunnel via the API.
4. Contact Anthropic so that it can investigate.
5. Re-provision a fresh tunnel and rotate OAuth tokens on the MCP servers.
6. Review logs before restoring service.